**`status` as a clue to the kind of control**

`status` is the main hint to whether a control is automatic, manual or information-only, because the Claude Compliance API Security posture response has no field for that. Values such as `matches_profile` (automatic), `attested_completed` (manual) and `descriptive` (information-only) each belong to one kind. Three values are ambiguous. `failed` occurs on automatic and manual controls, and a `null` `current_value` marks the manual ones. `not_applicable` and `not_evaluated` can appear on a control of any kind.